While wiring up an integration, a junior developer named Kofi tries to fetch Anthropic's list of qualifying organizations by putting a policy name, `efs_edc_20261119`, at the end of the URL. He is unsure what value belongs there.

The Claude API's Get Eligibility List endpoint, which is in beta, takes a single path parameter named `eligibility_list_id`. It is a string holding the ID of the version to read, and such IDs start with `elst_`. A version is one complete, unchanging file of the organizations that Anthropic has determined meet the definition in one of its policies. The policy name appears in the example response's `policy` field and is a different value from the ID.

With an ID such as `elst_011CZkZEw1jJdr7oATSiWoB2`, Kofi's request line reads:

```
GET /v1/user_profiles/eligibility_lists/elst_011CZkZEw1jJdr7oATSiWoB2
```

His platform must be one that Anthropic has approved for this call.